After her company switched Claude Desktop to the Enterprise Admin Console, Lena, a backend developer, found her coding sessions back in the sidebar groups she had made, but the `.env` file and logs she had attached were gone.

This is expected behavior for automatic import in Claude Desktop 5.11492.0 or later. It migrates sessions in both the Claude and Code tabs, inside their custom sidebar groups. Tasks keep their connected folders, and sessions in the Claude tab keep most attached files. Files attached to Code sessions don't come along, and neither do some files attached in the Claude tab, including configuration files such as `CLAUDE.md`, `.mcp.json`, and `.env`, plus files that a nearly full disk had no room for. Lena needs to attach those files again herself.